After a Model Context Protocol (MCP) receiver creates a task for an incoming request, SEP-1686 (the Tasks proposal created on 2025-10-20) obliges it, at MUST level, to inform the sender that polling can start. The message's parameters are empty apart from `_meta`, where the task ID sits under `modelcontextprotocol.io/related-task`:

```json
"params": {
  "_meta": {
    "modelcontextprotocol.io/related-task": {
      "taskId": "786512e2-9e0d-44bd-8f29-789f320fe840"
    }
  }
}
```

The notification's method is `notifications/tasks/created`. The requirement reflects the experimental tasks design shipped in the `2025-11-25` specification, without any protocol changes made after the proposal became Final.